An electronics hobby site lets members submit circuit designs for Claude to check. On the most intricate ones, Claude reasons until the output limit is gone and never delivers a verdict. The developer's workaround sends the same request again from scratch, which throws away reasoning that was already paid for.

Resumable Messages, a beta feature of Claude Platform, fit this case. They let Claude continue the same reasoning in another request. The underlying problem is that thinking, Claude's work before the answer, counts toward `max_tokens`, and long thinking can use the entire limit before the answer begins. With Resumable Messages, the follow-up request carries on that reasoning.

Since the feature is in beta, the developer should also know the other two remedies: raise `max_tokens`, or lower effort, the control for how readily and how deeply Claude thinks.